**Q: I just wrote my first Claude Code hook that fires when a session opens. Apart from running my script, what can it change about the session?**

That event is `SessionStart`, which runs when Claude Code starts a new session or resumes an existing one. Its JSON output can do five things, each through a field inside `hookSpecificOutput`:

- `additionalContext` adds context for Claude.
- `initialUserMessage` supplies the first user message.
- `sessionTitle` sets the session title.
- `watchPaths` lists files to watch.
- `reloadSkills` triggers a re-scan of skills.

Return the field for each effect you want, next to `"hookEventName": "SessionStart"`. These five come in addition to the JSON output fields available to all hooks.

```json
{
  "hookSpecificOutput": {
    "hookEventName": "SessionStart",
    "sessionTitle": "auth-refactor",
    "reloadSkills": true
  }
}
```